**The "use your judgment" system prompt instruction**

The following system prompt instruction keeps tool triggering conservative in the Claude API:

```text
Use your judgment about whether to call a tool or respond directly.
```

Tool triggering means the model's per-turn decision, under the default `tool_choice` of `{"type": "auto"}`, to call a tool or reply without one. For a model such as Claude Opus 5.6, this wording works in the opposite direction from instructions like `"Use the tools to investigate before responding."`, which increase tool use.